# Worked example: making a 200K conversation eligible for idle compaction

Priya uses Claude Code in an interactive terminal session on a 200K context window. She wants idle compaction, the feature that compacts a long conversation while she is away so that her next message sends only a summary. It never runs, so she tests her session against the five conditions, all of which must hold.

1. **Session type.** A terminal session qualifies. The VS Code extension's chat panel would too, as would the desktop app's Code tab when the session runs on her machine or over SSH.
2. **Auto-compaction.** `autoCompactEnabled` is on. In the VS Code chat panel or the desktop app, `precomputeCompactionEnabled` would also need to be something other than `false`.
3. **Prompt cache.** Her conversation is on the one-hour prompt cache TTL (time to live).
4. **Idle time.** About an hour passes after her last request, and her computer stays awake for that long.
5. **Size.** The context must reach the token threshold, which defaults to 200,000. This is the condition that fails.

On a 200K window, auto-compaction happens before the context gets to 200,000 tokens, so the default threshold is never met. Priya lowers it in `settings.json`:

```json
{
  "env": {
    "CLAUDE_CODE_IDLE_COMPACT_MIN_TOKENS": "150000"
  }
}
```

Conversations that reach 150,000 tokens now qualify. The variable expects a positive whole number, and its floor is `100000`. Had Priya entered `80000`, Claude Code would have raised it to `100000`.